**Where Anthropic fetches keys for a discovery-mode issuer**

In the Claude API, a federation issuer (a trusted external OIDC identity provider) in discovery mode with no `discovery_base` gets its OIDC discovery document and signing keys from the same URL that is compared with the JWT `iss` claim. One edit then has two effects: the expected `iss` value changes, and the place the JSON Web Key Set is fetched from moves with it. That shared value is `issuer_url`, an optional body parameter of Update Federation Issuer at `POST /v1/organizations/federation_issuers/{federation_issuer_id}`.